`createBulletList(items, style)` turns an array of strings into bullet paragraphs in the S&P Global tear-sheet skill. The style "synthesis" is the default and uses a left indent of 360 DXA with a hanging indent of 180. The style "informational" uses a left indent of 180 DXA and no hanging indent. Each paragraph begins with a "•" text run, is set at size 18 and has spacing after of 60.

```javascript
function createBulletList(items, style = "synthesis") {
  const indent =
    style === "synthesis"
      ? { left: 360, hanging: 180 }   // 360 DXA left, hanging indent for bullet
      : { left: 180 };                 // 180 DXA, no hanging
```